Two lifetimes apply to what Claude produces when it runs code in a sandbox through the Claude API. Data in the server-side container is kept for up to 30 days. A generated file stored outside that limit stays until the developer deletes it, and that longer lifetime belongs to files the code execution tool creates in the Files API.